AI Fluency for pK-12 Train the Trainer, a Claude Academy course for pK–12 educators, recommends that learners have access to an AI tool so they can practice hands-on. The examples shown in the course use Claude.ai. That choice is not a requirement, since any AI tool will work for the practice.